The Valuecase App is a listing on the Claude marketplace with an "Add to Claude" button. Its stated uses are creating customer onboarding portals and digital sales rooms, updating action plans, and tracking client onboarding progress. The app works through Valuecase MCP, the connection that links Claude to a user's Valuecase workspace, so these jobs are carried out from a conversation with Claude.